Inviting an admin to a Claude Platform organization, changing an admin or removing one is not something a CI workload can do with the token that it minted from its identity provider's JWT. A workload in that position acts as a service account, and although it can manage issuers and workspace-scoped federation rules through the Admin API, admin membership is closed to it. The credential with this limit is the federated token of Workload Identity Federation (WIF).